**Q: First beta header mid-conversation on the Claude API: cache miss?**

Not in Anthropic's test of October 21, 2026. The case matters because a first per-message effort change may be the first request to carry a beta header. The test used 5,000-token conversations on Claude Fable 5.1, Claude Opus 5.5, Claude Sonnet 5.5, and Claude Haiku 5.5, plus 100,000-token conversations on all of those except Claude Fable 5.1, all with one-word replies. The request that introduced the header read everything the previous request had cached, 54 times out of 54. A mid-conversation system message sent with no beta header also read everything, 15 times out of 15.